Before granting the web tools of Claude Managed Agents access to a host in a `limited` networking environment, consider whether the sandbox should reach that host as well, because it will. A single environment list decides both which hosts `web_search` and `web_fetch` may return content from and which hosts are open to the sandbox. That list is `allowed_hosts`, and a host placed there for the web tools' sake is not confined to those tools.